Sales managers at a furniture wholesaler keep messaging Olu, the only database developer, with questions such as "Which stores ordered the most chairs in June?" He writes each query by hand and would like a tool that turns their plain questions into queries.

The Claude Cookbook has two recipes for converting natural language into SQL, both under RAG & Retrieval. "How to make SQL queries with Claude" (Alex Albert, March 2024) gives Claude the database schema, the description of the tables and columns, as context and generates SQL from the question. "Text to SQL with Claude" (Mahesh Murag, September 2024) uses three techniques: RAG (retrieval-augmented generation), chain-of-thought, and self-improvement.

Olu starts with the March recipe by supplying his schema alongside each manager's question. The September recipe is the one he reads when he wants to add retrieval, step-by-step reasoning and self-improvement.